After a twelve-message exchange with a wholesale buyer, a coffee roaster named Jonah wants the conversation recorded in HubSpot. He hopes for something his partner can skim, without the entire back-and-forth pasted in.

On its email path, the `crm-autopilot` skill from Anthropic's Small Business plugin logs the thread as a HubSpot Email engagement, the activity type `EMAIL`. The reference file `hubspot-fields.md` lists what gets set:

- `hs_email_subject` holds the thread subject.
- `hs_email_text` holds a summary, not the full thread.
- `hs_timestamp` holds the time of the latest message.

The engagement is associated with the contact or contacts and with the deal. For Jonah, the result is an entry that carries the thread's subject line and a condensed account of the exchange. It is dated at the twelfth message rather than the first, and it is linked to both the buyer and the wholesale deal.